"Create account" is a better label than "Submit" because it is specific, and "Start free trial", "Save changes" and "Download report" all work by opening with a verb. A label should also agree with the outcome it produces. These three points, a leading verb, specificity and a match between label and outcome, make up the pattern for CTAs (calls to action) in the ux-copy skill of Anthropic's Design plugin.